**I heard `inferenceGatewayOidc` is deprecated in Claude Desktop. Do I have to rip it out right now before gateway sign-in breaks?**

No. Claude Desktop v2.7032.0 (2026-09-22) deprecated three gateway sign-in spellings, but it set no end date, and the original spellings keep working. The replacements are:

- `inferenceCredentialKind: "interactive"` together with `inferenceGatewayOidc` becomes `"external-idp"`. Versions 2.7032.0 and later already read the old spelling as `"external-idp"`.
- `inferenceGatewayOidc` becomes `inferenceIdpOidc` with `inferenceCredentialKind: "external-idp"`.
- `inferenceGatewayOidcAuthFlow` becomes `inferenceIdpAuthFlow` together with `inferenceIdpOidc`.

Timing matters more than speed here. Switch to the new spellings only once every desktop in your fleet is on 2.7032.0 or later.